**The `options` field of `test()` for Claude Code mods**

`options`, a field in the object passed to `test()` from `claude-code/testing`, supplies the `userConfig` values for the Claude Code mod under test. `userConfig` holds the configuration values that a mod's manifest declares. The mod's `register(on, options)` function receives what the test passes, and any value the test leaves out is filled in from the manifest's defaults.

```typescript
test('uses the configured greeting', { options: { greeting: 'yo' } }, async ($, on) => {
  // register receives { greeting: 'yo' } plus the manifest's other defaults
})
```